Markifact's GA4 Audit, a plugin in the Claude plugin marketplace, runs 58 checks on a Google Analytics 4 (GA4) property, according to its listing. Every check receives one of three scores: Pass, Evaluate or Fail. The scoring is applied check by check, so each of the 58 items gets its own result.